Before building a custom video session app on Zoom, a developer should have a web development environment ready, hold an SDK Key and Secret, and have obtained Video SDK credentials from the Zoom Marketplace. Those three items make up the prerequisites list for the Zoom Video SDK in `build-zoom-video-sdk-app`, a skill of the partner-built Zoom plugin for Claude in Anthropic's knowledge-work-plugins repository.